Anthropic's internal defect-search benchmark, run 10 times per setting, measured what two Claude models lose at `low` effort, where effort governs thinking, tool calling, and self-verification. Claude Opus 5.5 dropped 34 points at `low` compared with `medium` and cost about a fifth as much. Claude Fable 5.2 dropped 4.3 points at `low` compared with `high` and cost 37% less. The starting levels differ between the two comparisons: `medium` for Claude Opus 5.5 and `high` for Claude Fable 5.2.